A solo developer built a recipe-planning app months ago and has never added monitoring. She now wants a record of each Claude request and asks what has to happen first.

What she needs is OpenTelemetry tracing in the Anthropic SDK, and setup starts with installation. Step one is to install the Anthropic SDK, or upgrade it to the latest version if it is already there. Her copy is months old, so she upgrades.

Whether a second install is needed depends on the application. Hers doesn't use the OpenTelemetry SDK yet, so she also installs it with a console exporter, which prints spans (records of single operations) to the console. That lets her see spans before connecting any observability platform. An application that already uses the OpenTelemetry SDK skips this second install. Next comes registering a tracer provider, the object that creates spans and hands them to the exporter.